**Q: My agent file is called `triage.md`, nothing special in the name. When `ant apply` walks a directory, can it still find it?**

It can, through location or content. During a directory walk, the Anthropic CLI's `ant apply` (`ant` 2.18.0 or later) counts these as Claude Managed Agents resources whatever they are named:

- a file sitting directly in `agents/`, `environments/`, `memory_stores/`, `vaults/` or `deployments/`
- a file with a top-level `type:` key
- any directory that holds a `SKILL.md`

So `agents/triage.md` qualifies by location. Note the word "directly": the folder rule covers files placed right in those folders. A separate rule recognizes filenames that are or start with `agent`, `environment`, `memory_store` or `deployment`.